**Q: I administer our gateway and turned on `sandbox.autoAllowBashIfSandboxed` in its managed settings. I expected it to apply silently, but Claude Code is asking people for approval. Misconfigured?**

No, your configuration isn't the cause. Claude Code 2.1.353 (December 18, 2026) changed Claude Code to ask for approval when a gateway's managed settings turn on `sandbox.autoAllowBashIfSandboxed`. The approval request that your users see is the intended result of that change.

The condition is specific. It concerns that one sandbox setting, and it concerns the case where a gateway's managed settings are what turn it on. It may help to tell your users to expect the request, so that they recognize it when it appears.